A junior associate at a law firm has been handed a dispute governed by Lithuanian law. Her supervising partner will check every authority she cites, so she wants research help whose references can be traced back to the original texts.

Vasara is a plugin listed in the Claude marketplace for this kind of work. It searches case law and legislation across Lithuania and the EU. According to its listing, Vasara gives Claude direct access to Lithuania's primary legal sources, "with citations it can verify." The verifiable citations answer her worry about the partner's review, since the listing presents them as something Claude can check. To start, she opens the Vasara listing in the Claude marketplace and chooses Add to Claude. She also needs a Vasara account, which can be free or paid.